**Q: I'm writing a parser for what comes back after answering a review case. Is it just an acknowledgment, or a full object?**

The Claude API's beta Respond to Review Case endpoint (`POST /v1/compliance/review/cases/{case_id}/respond`) returns a `BetaComplianceReviewCase` object, the record of flagged messages, listed by ID and without their content. An example 200 response with placeholder values shows these fields:

```json
{
  "id": "id",
  "created_at": "2019-12-27T18:11:19.117Z",
  "enforcement_action": {
    "type": "refusal"
  },
  "enforcement_actions": [
    {
      "type": "refusal"
    }
  ],
  "organization_id": "organization_id",
  "policy_categories": [
    "cyber"
  ],
  "status": {
    "type": "open"
  },
  "transcripts": [
    {
      "item_id": "item_id",
      "user_profile_id": "user_profile_id"
    }
  ],
  "type": "compliance_review_case",
  "updated_at": "2019-12-27T18:11:19.117Z",
  "workspace_id": "workspace_id"
}
```

Each `transcripts` entry carries `item_id` and `user_profile_id`, and the top-level `type` is `"compliance_review_case"`.